**Default and ceiling of `max_iterations`**

`max_iterations` has a default of 3 and an upper limit of 20. It belongs to `user.define_outcome`, the Claude Managed Agents (beta) event that sets a goal along with a rubric. An event that leaves the field out gets 3, and one that sets `"max_iterations": 5` gets 5. After a client sends the event, the platform echoes it back with two added fields, `outcome_id` and `processed_at`.